`synthetic_marker` is the `provenance` type on the message that stands in for the system prompt in a Claude Compliance API local session transcript (Claude Enterprise only, for sessions on users' machines). The marker normally appears once per session, and a session with no available content has none. Its relevant fields look like this:

```json
"provenance": {"type": "synthetic_marker"},
"content": [
  {"type": "text", "text": "[system prompt content not shown]", "truncated": true}
]
```

The system prompt itself is never returned. Thinking blocks, tool definitions and MCP server configuration are left out as well.